Before retiring a shared Claude configuration, a ski resort's developer replays the change history to see which Slack channels still use it. The replay lists several seasonal channels that were removed last winter.

The shared configuration is a Claude Tag Bundle. Attaching it records `ccr_agent_proxy_profile_bound` in the Activity Feed, which is the only event when the attachment is made with the Claude Tag API (beta, Claude Enterprise organizations only). Detaching it records `ccr_agent_proxy_profile_unbound`. Both hold the channel's or workspace's agent ID in `scope_id`, not `agent_id`.

Removing a channel also detaches its Bundles, with no event for each Bundle. The replay must treat `ccr_agent_deleted` as detaching them all, by dropping every attachment whose `scope_id` equals that event's `agent_id`. Changes made while the Compliance API was off are absent from the feed.